A sports-league scheduling product already has code that parses each row returned when it reads a Claude workspace's caps. Now that the product also changes caps, the developer has started on a second parser for the reply.

One parser covers both. In the Claude Rate Limits API, a workspace update (`POST /v1/organizations/workspaces/{workspace_id}/rate_limits/{rate_limit_id}`, with Admin API credentials, not available on Claude Platform on AWS) returns the changed group's entry in the same shape as one item of the workspace list endpoint's `data`. It is a single object with six fields:

* `workspace_id`, the workspace that was changed
* `rate_limit_id`, the ID used to target the group
* `type`, which is `workspace_rate_limit`
* `group`, describing the rate limit group
* `models`, the models the group covers
* `limits`, the workspace's overrides on that group after the change

The developer passes the object straight to the row parser, with no `data` list to unwrap.